An infusion nurse reviewing a draft trial protocol notices that it names the route of the study drug but never says how to give it. The Step 3 intervention subskill of the clinical-trial-protocol skill, in Anthropic's anthropics/healthcare repository, asks Claude for administration instructions that match the route. For an IV drug, those are infusion preparation, infusion rate and duration, pump requirements and line flushing. For a PO (oral) drug, they are timing relative to meals and swallowing instructions, such as taking it with water and not crushing it. For an SC (subcutaneous) drug, they are injection technique, rotation of injection sites and needle specifications. The subskill also asks for the dosing days within each cycle, with the example "Days 1, 8, and 15 of each 21-day cycle." Protocols from this skill are preliminary and require professional consultation.